**Q: We have loads of Slack channels. I assume I have to list every single one if I want Claude's company digest to cover it?**

You don't. With the Slack connector enabled, your prompt can name the channels you already know are important and also ask Claude to include any others where major decisions happened. Claude Academy's example prompt for a company newsletter does exactly that:

```
Pull information from relevant channels in my Slack, such as #company-announcements, #product-updates, #leadership, and any other channels where major decisions happened.
```

The three named channels tell Claude where you want it to look, and the last clause lets it bring in decisions from channels you didn't list. Claude can read across all your channels to identify which updates are important to include.